`client.put()` shares a rule with `client.post()` and `client.patch()` in the `anthropic` Python SDK 1.x: an iterator for a streaming upload is passed as `content=`. These are the client's low-level request methods. Their other payload argument, `body=`, is unsuitable for the iterator, because 1.x always JSON-serialises whatever `body=` receives on `client.get`, `client.post`, `client.put`, `client.patch` and `client.delete`.

```python
# chunks is an iterator that yields the upload data
client.put("/v1/example", content=chunks, cast_to=httpx2.Response)
```